**Troubleshooting a Zapier build in the build-connector skill**

The build-connector skill, part of Anthropic's small-business plugin, anticipates several situations when Claude works through the Zapier MCP server. Each has a prescribed response.

**Only two Zapier tools appear.** A `ToolSearch` for `discover_zapier_actions` that surfaces just `authenticate` and `complete_authentication` means the Zapier platform isn't connected. Claude calls the platform's Zapier authentication tool and gives the owner the authorization URL to complete in a browser, after which the other tools become available automatically. Individual apps still need their own connection step.

**The redirect page shows an error.** The owner tries again from the connector's own settings page. Claude must not ask them to paste the callback URL or an authorization code into the conversation, since the transcript would then hold a credential.

**An action fails with a default-connection message.** The error looks like this:

```
No default connection is set for Outreach, which is required before running
its actions.
```

The app's connection step was left incomplete, and the message names the fix. Claude finds the `connection_id` with `list_zapier_connections` and passes it to `manage_zapier_connections` as `default_connection_id`. According to the skill, Zapier demands a default even for an app with one connection, so that the owner makes a conscious choice.

**The owner has two accounts for the same app.** With two Slack workspaces, or a personal and a work Gmail, Claude doesn't contest which should be the default. It passes the specific `connection_id` on each `execute_zapier_read_action` or `execute_zapier_write_action` call.